**Signing with AWS credentials to add a workspace to a telemetry destination**

AWS credentials authenticate the request when a workspace is added to a telemetry destination through Claude Platform on AWS. Curl's `--aws-sigv4` option signs the POST using the region and `aws-external-anthropic`. The workspace being added is `$WORKSPACE_ID` in the path, while the `anthropic-workspace-id` header takes a separate variable.

```bash
curl https://aws-external-anthropic.$AWS_REGION.api.aws/v1/organizations/telemetry_destinations/$DESTINATION_ID/workspaces/$WORKSPACE_ID \
    -X POST \
    -H 'anthropic-version: 2026-10-21' \
    --aws-sigv4 "aws:amz:$AWS_REGION:aws-external-anthropic" \
    --user "$AWS_ACCESS_KEY_ID:$AWS_SECRET_ACCESS_KEY" \
    -H "x-amz-security-token: $AWS_SESSION_TOKEN" \
    -H "anthropic-workspace-id: $ANTHROPIC_AWS_WORKSPACE_ID"
```

This is the AWS form of the Add a Telemetry Destination Workspace endpoint.